Last week's upgrade slowed down a sports-league scheduling agent, and the team wants the previous release back. Its chart values files are still in Git, dated from before a leaked signing key was replaced.

Those files need attention first. When self-hosted Claude Managed Agents rolls back an upgrade, the old release starts from its old values files or Compose directory. After a change or leak of the agent identity key, which signs the tokens that name agents, they may hold or name an earlier key. If they do, replace it with the key in use and its files before the rollback. In that case, also match `published_key_files` to the settings in use, because the old list can return a leaked key to the key set that you publish.